To let people sign in to a Claude Team plan, Enterprise plan or Claude Console organization through the company's Identity Provider, the organization sets up single sign-on. The work begins at claude.ai/admin-settings/organization (Owners and Primary Owners) or platform.claude.com/settings/identity (Console Admins; that page shows up only once Sales has enabled SSO or a merge proposal is complete). In the Authentication section, the control to click is "Setup SSO" or "Manage SSO." A provider-specific guide walks through the remaining steps and finishes by asking the admin to check for errors with Test Single Sign-on.